Bulk Edit Listings for Etsy, a Claude marketplace plugin for editing many Etsy listings at once, includes six skills. They are bulk-edit-attributes, bulk-edit-prices, bulk-edit-tags, change-shipping-profile, schedule-bulk-edit and undo-bulk-edit. The first four change listing attributes, prices, tags or materials, and delivery profiles. Of the last two, schedule-bulk-edit plans a change for a chosen day and time, and undo-bulk-edit reverses a bulk edit.